**Items in the assumptions section of a latency report**

The assumptions section, headed "What was assumed", follows the results in a Claude API latency optimization report. It records:

- the scope of the work
- which wait is measured, and at which percentile
- the quality bar
- the cost limit
- the platform
- where and when the baseline was measured
- which documentation pages were opened, and when

The baseline's time belongs on the list because latency shifts with traffic load and time of day.